Competitor neglect is defined in Anthropic's "The Founder's Playbook: Building an AI-Native Startup" as the tendency to focus so intensely on one's own vision and execution that one systematically underweights what others are doing in the same space. The guide's antidote is to ask Claude for the most compelling argument that a competitor would succeed while the founder does not. Claude can analyze why the rival's approach is better, why customers would choose it, and why the founder's differentiators may be less defensible than assumed.